**Background note: origins and lineage of "AI Fluency for creative work"**

Anthropic wrote and developed the Claude Academy course "AI Fluency for creative work" together with two academics: Professor Rick Dakan, from Ringling College of Art and Design, and Professor Joseph Feller, from University College Cork. Dakan and Feller created the AI Fluency Framework, on which the course is based.

That framework supplies the course's definition of AI fluency, which is being able to interact with AI systems effectively, efficiently, ethically, and safely. Four interconnected competencies make up that ability, namely Delegation, Description, Discernment, and Diligence, and together they form a structure called the Two Nested Loops.

An earlier course, "AI Fluency: Framework & Foundations", is the base that this one builds on. The creative course adapts that material because authorship, distinctiveness, and the relationship with an audience create unique considerations for collaborating with AI. One consequence of this design is that the foundational concepts are covered only lightly. Participants who want a deeper understanding should finish "AI Fluency: Framework & Foundations" before starting the creative-focused curriculum.

The adaptation also shapes the goal. Creative professionals develop AI fluency in order to make intentional, analysis-driven decisions about using AI in their practice, while protecting what makes the work their own.

For anyone citing the course, the rights details are these:

- **Copyright:** 2025, Rick Dakan, Joseph Feller, and Anthropic
- **License:** CC BY-NC-SA 4.0
- **Support:** provided in part by the Higher Education Authority, Ireland, through the National Forum for the Enhancement of Teaching and Learning